# Setup checklist: before the first Claude Tag Bundle repositories request

Work through these items before writing code that manages the GitHub repositories of a Claude Tag Bundle. A Bundle grants Claude those repositories wherever it is attached in Slack.

1. **Organization type.** The Claude Tag API, which reads and replaces a Bundle's repositories, is open to Claude Enterprise organizations only. It is in beta, and its beta header is `experimental-claude-tag-2026-10-21`.
2. **General prerequisites.** The Claude Tag API prerequisites apply first, and the items below come on top of them.
3. **API key.** Use an Enterprise Admin API key and set it in `ANTHROPIC_API_KEY`.
4. **Scopes.** Reading the lists takes `read:claude_tag`. Changing them takes `write:claude_tag`.
5. **Bundle ID.** Find the Bundle and note its ID, which starts with `capp_`.
6. **GitHub.** Claude gets to repositories by way of its GitHub App, which is installed in a connected GitHub organization. The installation decides which repositories the app reaches. Any repository you plan to add has to be in a connected GitHub organization, and the app has to reach it there.

A read makes a good first request because it changes nothing. With the Python SDK:

```python
import anthropic

client = anthropic.Anthropic()

result = client.beta.organization.claude_tag.bundles.repositories.retrieve(
    "capp_011CZkZjLP1cWxj5EtMmdgbq"
)

for repository in result.repositories:
    print(repository)
```

The call takes the Bundle's ID, and that single request brings back both of the Bundle's lists: the write access list and the read-only list. The loop above prints the write access list only. This read does not exercise `write:claude_tag`, so confirm that scope separately before relying on the key for updates.